A dog-training app builds a lookup table of everything attached to a trainer's conversation, keyed by each item's identifier. The code was written when only uploaded files were involved, and it assumes that every item has such a key.

That assumption does not hold for Claude Managed Agents. In the Ruby SDK, the beta call `client.beta.sessions.resources.list(session.id)` returns a session's resources in `.data`, and a memory store entry among them has no `id`. Its `type` is the Symbol `:memory_store`, so the loop should test the type before it reads `entry.id`.

```ruby
listed = client.beta.sessions.resources.list(session.id)

by_id = {}
listed.data.each do |entry|
  next if entry.type == :memory_store
  by_id[entry.id] = entry
end
```

The comparison is against the Symbol `:memory_store`; the String `"memory_store"` would not be equal to it in Ruby.